**How do I build the Activity Feed URL for Claude Models on Google Cloud? I've been reusing our workspace base URL.**

Drop the workspace. For a Claude Models on Google Cloud (Anthropic managed) organization, Compliance API Activity Feed requests go to the base URL without the workspace, with this path appended:

```
/v1/compliance/activities
```

Authenticate those requests with Google Cloud credentials. Organizations of this type create neither a Compliance Access Key nor an Admin API key for the purpose.

The Compliance API has to be enabled first. Someone with the `roles/claude.admin` IAM role opens the Claude Console from the Google Cloud console and turns on the **Compliance API** toggle on the Compliance page.